A team deciding how to access Claude can work through four questions. What infrastructure does it run on? Where are the features it needs available? Which compliance requirements apply to it, and what pricing does it prefer? The answers point to one of two options, both of which provide Claude: a cloud platform or the first-party Claude API.